An engineering director wants usage of connected tools for one team only, counting activity from either Claude Code or Cowork. Her assistant has been downloading everything and deleting rows in a spreadsheet.

The `filter[]` parameter of the Claude API's Get Connector Usage endpoint scopes the results on the request itself, using `dimension:value` entries:

```
GET /v1/organizations/analytics/connectors?date=2026-03-10&filter[]=rbac_group_id:{id}&filter[]=product:claude_code&filter[]=product:cowork
```

Repeating the parameter within one dimension means OR, and across dimensions means AND, so this request reads "that group, and either product". The supported dimensions are `connector_name`, `product`, `rbac_group_id` and `user_id`, where `user_id` takes a tagged `user_...` id as emitted in responses. An unsupported dimension returns 400, and a request holds at most 100 entries. Her organization must be on a Claude Enterprise plan, and the API key needs the `read:analytics` scope.